Under the alts-brief skill of Anthropic's Claude for Financial Advisors plugin, Claude is told never to fabricate data in a client's alternative-investments brief. The ban names commitment amounts, NAVs (net asset values), call and distribution history, fund names, and performance metrics. Where a value is missing, the brief marks it "not available" or "— pending [source]" and never fills the cell with a guess.